# Incident Review: The Support Agent That Lost Its Reasoning at Midnight

**Setting.** This illustrative review concerns a support agent built on Claude Fable 5.2 through the Claude API. The model uses preserved thinking: the API checks each replayed `thinking` block against the `system` prompt, `tools` and earlier messages that produced it. After an edit, later reasoning is dropped (`drop_block`) or the request fails (`error`).

**Symptom.** Conversations that crossed midnight lost their earlier reasoning.

**Cause.** The harness rebuilt `system` on every turn, and the template contained today's date. When the date rolled over, the prompt bytes no longer matched the record.

**Corrections.**

1. The prompt is now rendered once, at conversation start, and stored. Later requests replay the stored bytes, whatever restarts, deploys, template updates or client versions come in between.
2. Facts that vary by session or request left both `system` and the opening message. The team removed date and time, the account line, working directory, environment, instruction files that only the developers control, feature flags, and model and client version. These are announced once, in the first user turn or in a `role: "system"` message appended after it.
3. Afterwards only changes are sent, each as a new message at the tail. In request JSON, placed after a user message:

```json
{"role": "system", "content": "The date has changed: it is now Tuesday (was Monday)."}
```

**Reviewer questions.** One reviewer asked whether the update is weaker than a rewritten prompt. It is not: a mid-conversation `role: "system"` message has system-prompt authority, becomes part of the record that later blocks are checked against, and invalidates nothing earlier. Another asked about betas. On Claude Fable 5.2 a plain message like this needs none; a beta is required only for `clear_at` and for the `tool_addition` and `tool_removal` blocks.